A deleted user profile ID on Claude Platform stops working in stages. After the delete, the user profile endpoints answer with a `404` for that `uprof_` ID. Inference requests carrying the ID can keep succeeding for up to about 10 minutes. Past that window, the platforms that check the ID on every request reject such requests with a `400`. Whichever platform you use, stop sending the deleted ID.